**Q: Out of habit I reach for subagents whenever a job needs several agents. Is that the right default in Claude Managed Agents?**

Usually not. For most work that needs more than one agent, dynamic workflows are the fit. A workflow is a program that the agent writes to run many agents in the background and combine their results. It suits work with many pieces, parallel work, and long tasks that should complete sooner, such as audits, migrations, deep research and cross-checking. Subagents fit when the agent must follow up after a report or needs listed specialists.

The agent determines when to start a workflow run, so tell it in its system prompt when to use one. Every agent in a run uses tokens, so set a session budget too. Multiagent orchestration is in beta, and Amazon Bedrock lacks the `multiagent_20261001` type.